**How `/employment-legal:customize` applies a change**

The `customize` skill in Anthropic's employment-legal plugin (anthropics/claude-for-legal) gives Claude a fixed sequence for editing a practice profile setting. Claude is to show the current value, ask for the new value, explain what changes downstream, confirm with the user, and then write the change to the config. One of the skill's guardrails reads "One change at a time," meaning Claude should not re-ask the whole cold-start interview.